**Q: I deleted a worktree folder by hand, then resumed the Claude Code conversation that had been using it. Now I get "Your worktree ... no longer exists." Did I break the session? Do I have to rebuild the folder?**

Nothing needs repairing. On an interactive resume, `Your worktree <path> no longer exists` means the worktree directory was removed. Claude Code handles it by clearing the worktree binding, which is the session's link to that directory, and continuing the session in your current directory.

Keep one consequence in mind: the session now runs without isolation. A worktree gave it a separate copy of the files to edit, and it no longer has that copy.